`created_at`, `updated_at` and `archived_at` are string attributes on each environment in the `anthropic_beta_environments` data source of the Anthropic Terraform provider. All three hold RFC 3339 timestamps. `created_at` records when the environment was created, `updated_at` records when it was last updated, and `archived_at` records when it was archived. For an environment that is not archived, `archived_at` is null.